Whether a Claude Managed Agents agent gets web access depends on what its job states. If the described work needs the web, access goes on; if the job is open-ended or general-purpose, it stays off. The switches are the `enabled` values of `web_fetch` and `web_search` in the agent toolset, shown here in Python in the off position.

```python
toolset = {
    "type": "agent_toolset_20260401",
    "default_config": {"enabled": True, "permission_policy": {"type": "auto"}},
    "configs": [
        {"name": "web_fetch", "enabled": False},   # True only if the job needs the web
        {"name": "web_search", "enabled": False},  # True only if the job needs the web
    ],
}
```